**How Claude Tag limits repeated gateway connection checks**

Gateway connection checks in Claude Tag's **Federated agent access** are limited per organization, so checks run by several admins add up together. Re-entering an address that's already registered also uses up a check, because it runs the check again; the exception is when **Skip the check** is selected. Once an organization has run the check too often in quick succession, admins must wait out the period stated in the dialog, which reads "Too many checks in a short time." and then gives the waiting time.